**We have our own wrapper around the SDK's `create` call and don't want another abstraction. Is the thread helper mandatory for Claude message threads?**

It's optional. A message thread, the beta feature that keeps a conversation on the server briefly so later requests send only new messages, is one field on the ordinary Messages API request. With an SDK's `create`, put the beta in `betas` and include `thread` on every request. With cURL, the beta goes in the `anthropic-beta` header. In Python:

```python
reply = client.beta.messages.create(
    model="claude-opus-5-6", max_tokens=16000,
    messages=[{"role": "user", "content": "Hi! I have a question about an order."}],
    thread={"type": "create"},
    betas=["message-threads-2026-08-12"],
)
```

The cost is bookkeeping. Your wrapper must store the whole conversation and replay it in a new thread when the API can't continue the old one.